**Q: A colleague told me the Benchling integration for Claude is a local plugin that runs on my laptop. Is that right?**

No. The Benchling integration depends on Claude's support for remote connectors. That matches what Benchling needs on its side: remote MCP (Model Context Protocol) has to be enabled for your Benchling tenant, along with Benchling AI (Deep Research) and V3 API access, including the AI Agents endpoint. On a Claude Team or Enterprise plan, an Organization Owner adds the connector using a Server URL obtained from Benchling. Individual users then connect through Settings > Connectors in Claude and authenticate with their Benchling account.